A union committee has been asked to draft a one-page statement on when AI is acceptable in members' jobs. Its secretary goes looking for rules that another worker organization has formally adopted.

The National Domestic Workers Alliance (NDWA), which built the Ask Aya support tool on Claude, ratified a set of core AI principles at its national assembly. Alistair Stephenson, NDWA's Chief Strategy and Impact Officer, listed them in a Q&A with Anthropic. AI must enhance and not degrade the quality of work. Human-centered care has to stay at the heart of everything. AI must protect worker privacy, it has to be opt-in, and it has to be worker-governed. Stephenson said these principles came out of NDWA's process of research, worker organizing, and governance.